**Worked Example: A Database Migration Across Two Sessions with AWS Transform**

Suppose a developer has the AWS Transform plugin for Claude and wants to move a SQL Server database to Aurora. Work with the plugin begins by asking Claude for a migration or analysis task, so the developer types one of the example prompts from the marketplace listing:

```
convert SQL Server to Aurora
```

The listing says this prompt plans and executes a database migration. It also says that each transformation follows a strict four-phase order so that nothing is skipped:

```
assess → plan → transform → validate
```

Assessment comes first, followed by the migration plan. The plugin connects to the AWS Transform MCP server, the server through which it runs assessments, generates migration plans, and executes transformations. The developer stays involved throughout, since human-in-the-loop checkpoints, where a person takes part in the process, are placed at every stage.

Imagine that the developer ends the session once the plan exists. Because state is persisted between sessions, the migration can resume from that point in a later session. The transform phase and then the validate phase remain to be done, in that order.

The same four phases would apply had the developer chosen another of the listing's example prompts, such as "migrate .NET Framework to .NET 8", "modernize my mainframe COBOL", "move VMware to EC2", or "upgrade Java to version 21".